Knowing which Agent Skills went into which Claude API requests depends on logs that the calling application writes itself. A team monitoring deployed Skills should add this application-level logging so that the Skills included in requests are recorded. The work falls to the application because usage analytics are, at present, not available through the Skills API (`/v1/skills`), the API used to upload Skills.